# The BetaProjectTags object

In the Claude Admin API, a project's tags are pairs of a name and a string value. They are read with Get Project Tags, `GET /v1/organizations/apps/projects/{claude_project_id}/tags`, part of the project tags beta for eligible Claude Enterprise organizations. Some projects can't have tags at all.

A successful call answers with status 200 and a `BetaProjectTags` object:

```json
{
  "claude_project_id": "claude_project_id",
  "tags": {
    "foo": "string"
  },
  "type": "project_tags"
}
```

The object has three fields. The `type` field names the kind of object and is always `project_tags`. The `claude_project_id` field holds the project's ID, which should be handled as an opaque string. The `tags` field is a map of strings.

Each entry in that map joins two things. The name on the left is the `key` of a tag key, and the string on the right is the value that this project has for that key. In the sample above, `foo` is the tag key's `key`, and `"string"` is the project's value for it.

Three rules decide what the map contains:

1. Archived tag keys are included, so a name's presence doesn't show whether its key is archived.
2. A key for which the project has no value is absent from the map.
3. A project with no tags yields an empty object, `{}`.

The map therefore describes the values that one project holds, and a tag key that the project hasn't been given a value for won't be visible in it.